The Claude Code Analytics API lets a Claude Platform organization monitor developer productivity and the adoption of Claude Code. Organization webhooks address a separate administrative need. With them, an organization registers webhook endpoints that receive events about enforcement actions on the organization's user profiles. The first is a monitoring API, and the second delivers events to endpoints you register.